Kofi has spent his morning on a login failure that appeared overnight. He has restarted things and reinstalled packages, and he does not want those same steps suggested back to him.

The content-rich debugging prompt example in Anthropic's guide "Scaling agentic coding across your organization" tells Claude Code both what changed and what was already attempted. It notes that the sample problem started after running `npm update`. Under "What I've tried" it lists restarting the PostgreSQL service, verifying credentials manually with psql, checking that the users table exists and has data, clearing the npm cache and reinstalling node_modules, and rolling back to a previous git commit, after which the issue persisted.

The prompt ends with its request: "Please help identify the root cause and provide a fix that addresses both the database connection issue and any potential problems in the authentication flow."